During an on-call shift, Ingrid wants a quick look from her terminal at the rule that admits her team's deployment job to Anthropic. She has the rule's ID and no wish to write a program for a single lookup.

One curl command against the Claude API's beta Get Federation Rule endpoint does it. A federation rule is the authorization rule binding an external OIDC identity to Anthropic.

```bash
curl https://api.anthropic.com/v1/organizations/federation_rules/$FEDERATION_RULE_ID \
    -H 'anthropic-version: 2026-10-21' \
    -H "Authorization: Bearer $ANTHROPIC_API_KEY"
```

She sets `FEDERATION_RULE_ID` to the `fdrl_...` ID. The variable name `ANTHROPIC_API_KEY` can mislead: the bearer value has to be an OAuth access token with the `org:admin` scope, and Admin API keys are not accepted. Ingrid can get such a token from `ant auth login --scope org:admin` or from a workload identity federation rule. A 200 response holds the rule as a `BetaFederationRule` object.